**`OfAuto` and the other typed forms of the Managed Agents `auto` policy**

`OfAuto` is the arm of the Go SDK's `PermissionPolicy` union that selects `auto`, the Claude Managed Agents policy under which the server evaluates each tool call. It is available in Go 1.72.0+. Java 2.63.0+, PHP 0.48.0+ and C# 12.48.0+ use `BetaManagedAgentsAutoPolicy`. An earlier release calls for an upgrade, or for building the request with cURL or `ant`.

```go
OfAuto: &anthropic.BetaManagedAgentsAutoPolicyParam{}
```
```java
.permissionPolicy(BetaManagedAgentsAutoPolicy.builder().build())
```
```php
permissionPolicy: BetaManagedAgentsAutoPolicy::with()
```
```csharp
PermissionPolicy = new BetaManagedAgentsAutoPolicy()
```